A recipe-planning app has long connected Claude to a grocery store's tool server from the first message. Its developer now plans to attach the server later, only when the user starts a shopping list, and is updating the team's notes on which terms govern these requests.

The notes on retention stay the same. On the Claude Messages API, requests that use the MCP connector, the feature that gives Claude tools from an MCP server, keep the connector's data retention terms. Adding the server partway through a conversation doesn't change that.

The later attachment is a beta. It uses a `role: "system"` message with a `tool_addition` block whose `definition` is an `mcp_toolset`, with connection details in `mcp_servers`. It needs the `inline-tools-2026-09-15` header plus one of `mcp-client-2026-09-15` or `mcp-client-2026-11-21`, whichever the platform accepts.